Sessions created by the server API key in self-hosted Claude Managed Agents can send agent tokens, the signed JWTs naming an agent, that say nothing about a caller. Tool listings and subagent calls are other cases where the token may not name one. An MCP gateway with a rule based on who created the session therefore has nothing to evaluate for such a tool call, and it should refuse the call. The claim whose absence triggers the refusal is `actor_sub`, which single sign-on can add to a tool call's token.